To find out whether the open source licenses in a code repository fit a practice's OSS policy, users of Anthropic's claude-for-legal IP Counsel Plugin (`ip-legal`) run the oss-review skill. When the document at hand is an agreement, namely an MSA, an SOW, a license or a contractor agreement, and the concern is its IP clauses, the skill to use in the same plugin is ip-clause-review.